A data team at a grocery chain has an assistant run analysis scripts on weekly sales exports. Their notes on how the workspace should be set up sit in a wiki page, and they want a reusable description of it on the platform. Claude Managed Agents covers this with the Environment, at `/v1/environments`. An environment is a template defining the configuration used to provision containers. A container is the isolated compute instance where the agent's tools, such as bash, file operations and code, execute. The template and the running instance are separate concepts: the environment describes, and the container does the executing. The team defines an environment for the analysis work, and each weekly session at `/v1/sessions` references it along with the pre-created agent's ID and that week's instructions.